The `anthropic_telemetry_destination` data source in Anthropic's Terraform provider returns ten read-only attributes about an OpenTelemetry destination: `created_at`, `delivery_health`, `display_name`, `endpoint_url`, `header_names`, `id`, `state`, `traces`, `updated_at` and `workspaces`. The human-readable `display_name` is null when none was set. The destination's settings for the traces it receives are in `traces`, and `workspaces` tells which of the organization's workspaces the destination covers.